An AI agent can keep working toward an attacker's goals long after the original injection if malicious instructions were implanted in its memory, compromising the present session and all later ones. Agents that carry context from session to session are exposed to this: their later reasoning may turn biased, turn unsafe, or actively assist data exfiltration. Anthropic's "Zero Trust for AI Agents" guide covers the threat as memory and context poisoning.